A university IT developer maintains the gatekeeper that reviews staff prompts to Claude. It crashed, Anthropic stopped calling it, and during the incident someone edited its settings in the organization's configuration. The gatekeeper is healthy again, but the team is still waiting for traffic to return by itself.

In Inference hooks, offered only to Claude Enterprise organizations, that gatekeeper is the AI security server, and sustained webhook failures trip a circuit breaker that stops enforcement. Anthropic normally runs automatic recovery checks, sending a test prompt to see whether the server answers with a valid verdict. Configuration changes by an Owner stop those automatic checks, which fits what the team sees.

There is a manual route. An Owner can turn **Enforce verdicts** back on at any time after a trip, without waiting for a recovery check. The developer should confirm that the server responds correctly and then ask an Owner to do so.